In the config file of a piano-practice journal sits a single constant meant to switch on conversation summaries. The developer plans to try both of the Claude API's server-side approaches and assumes one beta header will unlock them together.

It takes two. Compaction, where Claude writes a summary that replaces a conversation's older turns, comes in two beta kinds, and each has its own beta header. The value `compact-2026-09-04` belongs to compaction on demand, where the application requests the summary with the top-level `compaction` parameter. Compaction at a token threshold, where the API compacts once input tokens reach a trigger, has a different header.

The journal should therefore store a header value for each kind and send the one that matches the request. API support is also defined separately for each kind, so the developer should check platform compatibility for both.